# Code review: shutdown handling in a Python self-hosted worker

**Context.** The change adds a worker for a Claude Managed Agents self-hosted environment, in which tools execute in our container. The agent has a memory store attached. Inside an async `main`, the submitted code reads:

```python
async with AsyncAnthropic(auth_token=environment_key) as client:
    worker = EnvironmentWorker(
        client,
        environment_id=environment_id,
        environment_key=environment_key,
        workdir="/workspace",
    )
    await worker.run()
```

**What is right.** The construction is correct. `EnvironmentWorker` is imported from `anthropic.lib.environments`, the two values come from `ANTHROPIC_ENVIRONMENT_KEY` and `ANTHROPIC_ENVIRONMENT_ID`, and the async client authenticates with the environment key through `auth_token`.

**What needs to change.** The deploy script stops this worker by killing the process. That skips the worker's own exit path. Anthropic stores the contents of memory stores, copies them into our sandbox for the session, and receives changes back. When the `worker.run()` task is cancelled, the worker halts its in-flight work item and uploads the memory files that changed. Please replace the last line so that signals cancel a task:

```python
task = asyncio.create_task(worker.run())
loop = asyncio.get_running_loop()
for signum in (signal.SIGINT, signal.SIGTERM):
    loop.add_signal_handler(signum, task.cancel)
with contextlib.suppress(asyncio.CancelledError):
    await task
```

This needs `asyncio`, `contextlib` and `signal` imported, and the script should send SIGINT or SIGTERM.

**On the TODO about `run_one()`.** The comment proposes switching to `worker.run_one()` later. `EnvironmentWorker` has no such method. Work items are claimed either by `.run()` or by the mid-level poller, so please remove that note.